**Is there a simple tool-count rule for turning on tool search?**

*I'm new to the Claude API. I have 7 tools today, and next quarter we'll connect several MCP servers.*

Ten is the dividing line. With fewer than 10 tools, standard tool calling, where every definition is loaded into context up front, is the better fit, so your 7 tools don't call for anything more on count alone. At 10 or more available tools, use the tool search tool, which lets Claude search the catalog and load only the definitions it needs. Aggregating multiple MCP servers (200+ tools) is also a case for tool search, which describes your plan for next quarter. Count is one signal among several; definitions that exceed 10k tokens justify tool search as well.